Compaction is an advanced feature of the Claude API with its own setup. It has a trigger config, which configures how compaction is triggered. Availability has conditions: compaction works only on supported models, and it uses beta headers. Setting it up means considering the trigger config, the model and the headers.